The usage fields `cache_read_input_tokens` and `cache_creation_input_tokens` reveal how prompt caching actually behaves for a Claude API application. A cost profile pairs them with a look at the request code for `cache_control` breakpoints that are already in place. The code shows what caching has been set up, and the two fields show what it does in practice. Applications that log `response.usage` per request can supply this evidence at no API cost.